# Design note: storing plugin marketplace records

This note describes a table for an inventory tool that copies objects from List Plugin Marketplaces (`GET /v1/organizations/plugin_marketplaces`), part of the Claude API's Plugins API for Claude Enterprise organizations. A plugin marketplace is where Plugins live.

**Identity.** The primary key is `id`, a string prefixed `marketplace_`. The `type` field needs no column, as it always equals `plugin_marketplace`. The `name` can be written once because it is fixed for as long as the marketplace exists. `created_at` is an RFC 3339 timestamp, and `owner` identifies either the organization or the member whose personal marketplace it is.

**Origin.** `source` separates uploaded content (`manual`) from content synchronized out of the Git repository that the owner connected (`github`, `gitlab`, `public_git`). The tool never presents the Git-backed ones as upload destinations, since nothing can be uploaded into them.

**Installation default.** `default_installation_preference` is nullable. In an organization marketplace it is the organization-wide setting that a Plugin gets when it has no setting of its own, named `required`, `auto_install`, `available` or `not_available`. A member's personal marketplace reports null.

**Synchronization time.** `last_sync_ended_at` is also nullable and RFC 3339. It marks the end of the latest attempt that finished, successful or not, so the interface must not label it "last successful sync". For a repository marketplace on which no synchronization has run, it is the creation time. Marketplaces that are not synchronized from a repository have null.

**Open value sets.** `source`, `sync_status` (the latest synchronization outcome) and `default_installation_preference` are stored as free text rather than closed enumerations. The Plugins API passes through, exactly as stored, any value it does not yet name, and a strict constraint would reject such rows.